On a site visit with only his phone, a real estate agent remembers the presentation he made with Claude the night before. His business partner wants to see it, and he wants some wording on the second slide changed.

Anthropic says anything made with Claude Design, Claude Slides, or Claude Docs lives at one shareable link that can be opened on a phone. These are Claude's tools for visual work, presentations, and documents, all in beta on paid plans as of September 16, 2026. The agent opens the link on his phone and passes it to his partner. For changes, he has two options: select an element and move it himself, or tell Claude what he wants changed. A misplaced heading suits the first, and the rewording suits the second.